**Q: How much say do I get while the UI5 Modernization plugin checks its own work? I'd like to be able to step in, but some of my teammates would rather let it run.**

The UI5 Modernization plugin for SAPUI5 and OpenUI5 apps supports three verification modes:

- **Full autonomous:** automated build/test, with up to three self-remediation retries.
- **Half autonomous:** build/test with user decision points.
- **Manual:** summary-only, for external verification.

Half autonomous matches your preference, because it includes points where the user decides. Full autonomous suits teammates who want it to run unattended, with the limit that self-remediation is retried at most three times. Manual mode provides only a summary and leaves the verification to be done outside the plugin.